While debugging a flaky integration, Omar wants his Model Context Protocol (MCP) server to send diagnostic messages back to the client. His old routine set a log level once and then watched messages arrive. Against a server on MCP specification revision 2026-07-28, he gets no log messages at all.

Revision 2026-07-28 removed three things (SEP-2575): `ping`, `logging/setLevel` and `notifications/roots/list_changed`. The log level is now chosen per request, through the key `io.modelcontextprotocol/logLevel` in the request's `_meta` field. Servers MUST NOT emit `notifications/message` for a request that did not include that field, which explains the silence. Omar removes his `logging/setLevel` call and adds `io.modelcontextprotocol/logLevel` to the `_meta` of each request he wants logs for. Those log notifications arrive on that request's own response stream. He also strips out any remaining `ping` calls.